**We're on Legacy ZDR. If I switch on 30-day retention in one workspace to use Claude Fable 5.1, only the Fable traffic gets retained, correct?**

Not correct. The setting is scoped to the workspace and covers its requests to every model. It isn't limited to Covered Models, the models like Claude Fable 5.1 that require 30-day retention unless you qualify for zero retention. Your organization's other workspaces keep legacy zero data retention (Legacy ZDR). Take extra care with the default workspace: some apps let people sign in with a Claude Console account without choosing a workspace, and their requests fall back to it. Retention enabled there covers those requests too, so pick a different workspace to avoid retaining them.